**Q: I tried Bedrock a while back, then went back to my Claude subscription. Claude Code now tells me "Remote Control is only available when using Claude via api.anthropic.com". How do I find what's left over?**

Read the rest of the error, because it names whatever routed the session away from the Anthropic API. Examples are `CLAUDE_CODE_USE_BEDROCK` and a custom `ANTHROPIC_BASE_URL`, and the first is a likely leftover from your Amazon Bedrock trial. Remote Control requires a direct connection to the Anthropic API. Assuming your claude.ai login is eligible, the fix has three steps:

1. Unset the variable the message names.
2. Delete it from the `env` key in your Claude Code settings if you put it there.
3. Restart the session.